**We use Okta, and it insists the callback address match exactly, port included. Claude Desktop on 3P seems to pick a different port on each sign-in. Can I pin it?**

Yes. Set `redirectPort`, an integer in the `inferenceIdpOidc` object (available since version 2.7032.0), to fix the loopback port for the sign-in redirect. Left unset, it uses a free port each time. That suits Entra ID, which accepts any loopback port, but a provider that requires an exact match, such as Okta, needs it set. Register this there:

```
http://127.0.0.1:<port>/callback
```

The related `redirectHost` attribute accepts `127.0.0.1` or `localhost`. Choose `localhost` only if your identity provider's registered redirect URI specifies it, in which case the URI is `http://localhost:<port>/callback`.